**Q: I want to test how my server reacts to different client capabilities. What can I change about what the MCP Inspector tells the server it supports?**

Three fields in a catalog entry control this:

- `roots` lists the roots advertised through the `roots` capability, each with a `uri` and a `name`.
- `advertisedExtensions` holds per-extension overrides of which extensions the Inspector advertises, keyed by extension id.
- `elicitCapability` sets the advertised elicitation capability to `off`, `url`, `form` or `both`, and defaults to `both`.

```json
"roots": [{ "uri": "file:///Users/me/project", "name": "project" }]
```

`elicitCapability` is read only by `mcpdo`, the experimental connection client that installs as a separate binary. The web, CLI and TUI clients do not read it.